**Q: I always replay assistant turns untouched so thinking stays valid. Does that rule also apply when the turn includes a `fallback` block?**

That turn is handled differently. On the Claude API, when a turn holds a `fallback` block (part of refusals and fallback handling), leave out these blocks where they come before the final `fallback` block: `thinking`, `redacted_thinking`, client-side `tool_use`, and unpaired `server_tool_use`. Do it from the first time you send the turn back, and keep the `fallback` block itself in the position where it appeared. This omission doesn't break the preserved-thinking prefix check, the test that the conversation before a replayed thinking block is unchanged. Anthropic's Refusals and fallback page, under "Continuing the conversation", asks for it and gives the full list of blocks.